The admin console of a biotech lab uses a shared HTTP wrapper that automatically resends anything that looks like a server error or a rate limit. A developer is about to route claude.ai project removals through it, using Delete project in the Compliance API for the lab's Claude Enterprise organization.

The wrapper needs one check added first. When Delete project fails on a project in the new projects experience, the response can carry the header `x-should-retry: false`. In that case the call should not be repeated. The retry rules apply in order with the first match winning, and this header is first, so it overrides the usual handling of a 5xx (repeat with backoff) and a 429 (wait `retry-after` seconds).

After stopping, the console can call Get project details with a read-scope key covering the project's organization. If it returns the project, the project is not deleted yet.